After Claude Code auto-updates a plugin's files on disk, there are two ways to get the new version into use. You can wait, since updated plugins load by the next start of Claude Code. To pick up the new version in the session you already have open, type `/reload-plugins` in that session.